**Looking for a thinking budget on the newest Haiku?**

Setting the amount of thinking manually through `budget_tokens` is extended thinking, the approach of earlier Claude models. With Claude Haiku 5.5, a developer who wants more or less thinking adjusts effort instead, starting from the Claude API default of `medium`, and the model decides the actual amount. This arrangement, model-chosen depth steered by the effort parameter, is called adaptive thinking.